Two prompt edits for a Claude-powered calendar-scheduling agent were each predicted to cut tool calls. The first did reduce them, but cost came out level with the current configuration. The second was cheaper, although its tool-call count did not move. The developer wants to keep at least one.

Under the adoption gates of an eval-driven Claude cost search, both are rejections. The gates require a cost win beyond a registered margin and evidence of the predicted mechanism, as well as quality within a named band.

The first result is a cost tie with the right mechanism: an edit that didn't bite. The second is a cost win with the wrong mechanism: an unexplained confound, some cause other than the predicted one, that will not survive contact with production. She keeps the current prompt as the incumbent and proposes a new candidate with its own prediction.